**I'm writing onboarding notes for our self-hosted Claude Managed Agents server. We use Microsoft Entra ID. Does the standard login command work as is?**

It needs an extra flag. Terminal login normally uses the redirect URI `http://127.0.0.1/callback`, but Entra ID calls for a different one, and that changes both sides of the setup.

On the administrator's side, register the native application in Entra ID with the redirect URI `http://localhost/callback`. On the developer's side, add `-listen localhost:0` to the `cma-server-admin login` command, which is otherwise:

```bash
./cma-server-admin login https://cma.example.com
```

The rest of your notes can follow the usual flow. The command opens the sign-in page in a browser and writes the `cma-server` profile for the `ant` CLI, and each developer then exports `ANTHROPIC_BASE_URL` with the same server URL.